Whether location use can be switched off in Claude for Work, the Anthropic API or another Anthropic commercial product depends on why the location is being used. If the purpose is improving a feature such as web search, it can be disabled; this is optional collection for product features. If the purpose is protecting users and preventing abuse, it cannot be toggled off; this is mandatory collection for security and anti-abuse.